If callbacks from the Zoom Meeting SDK for Windows never fire, for instance the authentication result after a call to `SDKAuth`, the app may be missing something that the partner-built Zoom plugin's `zoom-meeting-sdk-windows` skill marks as critical. The app must keep pulling messages with `PeekMessage(&msg, NULL, 0, 0, PM_REMOVE)` and hand each one to `TranslateMessage` and `DispatchMessage`. In the skill's example it pauses between passes until the work is done:

```cpp
std::this_thread::sleep_for(std::chrono::milliseconds(100));
```

This repeating construct is the Windows message loop.